**Worked example: four Claude artifacts for one product launch**

Priya leads a launch and uses Claude on a paid plan. Over two weeks she needs four different things, and each matches one of Claude's named kinds of artifacts, the ready-made types Claude offers for common work.

**Week 1, Monday: mapping the plan.** The team has loose ideas and no structure. Priya picks Claude Whiteboards, in beta on paid plans, which is a shared board for mapping out ideas with a team and Claude. Planning a launch and running a retro are both typical uses, so she expects to want one again after launch.

**Week 1, Wednesday: the budget.** Costs need formulas, and her finance partner must edit the numbers too. Claude Sheets, also in beta on paid plans, is a spreadsheet with formulas that she, her teammates and Claude edit together. It is best for work like a budget or a forecast.

**Week 1, Friday: the signup flow.** Stakeholders want to click through the screens, and the screens should look like the company's product. Claude Design is best for a design or clickable prototype in a brand's colors and type, so she asks for that.

**Week 2, Thursday: the leadership review.** The launch story already exists in her conversation with Claude. Claude Slides turns a conversation into a deck. She reworks it slide by slide, then presents it from inside Claude.

A teammate without a paid plan could not repeat every step, since Claude Whiteboards and Claude Sheets are limited to paid plans.